Arjun added a login check to the Express server behind a camping gear shop's Claude connector. While logging requests, he sees that `req.body` is `undefined`, so the check has nothing to inspect.

In lazy authentication, an MCP server's HTTP handler runs a gate that reads the parsed JSON-RPC body to spot calls to protected tools and answers `401` when no valid token is present. Since the gate reads `req.body`, `express.json()` must be mounted on `/mcp` before the handler, and any request that it didn't parse must be refused. The TypeScript example server, built on `@modelcontextprotocol/sdk`, does this at the top of its `POST /mcp` handler:

```ts
if (req.body === undefined) {
  res.sendStatus(415);
  return;
}
```

Arjun mounts the parser first and adds this guard ahead of the token check.